The Claude in Academy setting belongs to Team and Enterprise organizations and doesn't apply when someone signs in to Claude Academy with a personal Claude account. People on the individual Free, Pro, and Max plans sign in with their Claude account and can use Claude in Claude Academy without an admin turning anything on. Their questions count toward their plan's usage.